One backup model doesn't feel like enough to Ngozi, who builds an internal tool in TypeScript. She wants to name two stand-ins for the times her main model is overloaded or unavailable.

The Claude Agent SDK's fallback option, `fallbackModel` in TypeScript and `fallback_model` in Python, takes either one model or several separated by commas in a single string. Both languages accept both forms. A list in TypeScript looks like this:

```typescript
const options = {
  model: "claude-fable-5",
  fallbackModel: "claude-opus-5,claude-sonnet-5",
};
```

A single backup in Python looks like this:

```python
options = ClaudeAgentOptions(
    model="claude-fable-5",
    fallback_model="claude-opus-5",
)
```

Two limits apply. The chain of backups has a cap, so the list cannot grow without bound. In TypeScript, giving a fallback that equals `model` throws an error at startup.